**Will Ctrl+C in `ant beta:sessions connect` kill my agent?**

*Ctrl+C stops whatever is running, right? I've been leaving the terminal open for fear of ending the session.*

It won't. `ant beta:sessions connect` is the `ant` CLI command that attaches a terminal to an existing Managed Agents session, and Ctrl+C there only detaches your terminal. Ctrl+D does the same when the input line is empty. The session carries on without you.

To return, run the command again with the same session ID. Reconnecting reloads the full history, so whatever happened while you were away shows up in the transcript. If you do want to interrupt the running agent, press Esc instead.